A moving company's quote-email drafter runs under SPIRE, and its developer has a note with several Anthropic IDs: one starting `fdis_`, one `svac_`, one `wrkspc_`. What is missing is the object that joins them so the drafter can call the Claude API.

That object is a federation rule in Workload Identity Federation:

```json
{
  "name": "spire-inference-worker",
  "issuer_id": "fdis_...",
  "match": {
    "subject_prefix": "spiffe://prod.example.com/ns/inference/sa/worker",
    "audience": "https://api.anthropic.com"
  },
  "target": {
    "type": "service_account",
    "service_account_id": "svac_..."
  },
  "workspace_id": "wrkspc_...",
  "oauth_scope": "workspace:developer",
  "token_lifetime_seconds": 600
}
```

`issuer_id` names the registered federation issuer. `target` names the Anthropic service account that the matching workload maps to, and `workspace_id` names the workspace. This example sets `oauth_scope` to `workspace:developer`. The rule has an ID of its own, beginning `fdrl_`, and the developer puts it in the workload's `ANTHROPIC_FEDERATION_RULE_ID` environment variable.